# Troubleshooting: a background session won't delete in Claude Code agent view

Agent view (`claude agents`, in research preview) lists background sessions, which are full Claude Code conversations that run without a terminal attached. You can delete a session by pressing `Ctrl+X` twice on its row or with `claude rm`. Several refusals came from older versions, so check which release you run.

**The delete was cancelled when the stop failed.** v2.1.216 made the double `Ctrl+X` delete the session even when the stop attempt fails. The same release kept a deleted session whose worker process had died from coming back at the next refresh.

**The worktree directory belongs to no git repository.** Every attempt was refused before v2.1.216. That release cleared an already-missing directory immediately. When files remained, the two routes differed: `claude rm` kept the directory, while the agent view double-press removed it unless another session's records also named it. For a directory created by a hook, the double-press ran your `WorktreeRemove` hook.

**Git no longer recognizes the worktree.** In v2.1.211 this delete began succeeding. It left the directory on disk and named its path.

**The session was dispatched from a non-git folder.** A session started in, say, a multi-repo workspace folder that later entered a worktree became deletable from agent view in v2.1.214, provided the worktree itself belongs to a git repository. Cleanup is resolved from the worktree, not from the dispatch directory.

**The background service had gone idle.** v2.1.214 also allowed a completed session to be removed in that state, with `claude rm` or from agent view.

**The row simply reappeared.** v2.1.211 replaced that silent return with the reason for the refusal on the row, including the underlying git error when the worktree couldn't be removed.